At the end of the month, an engineering lead wants to review a whole month of her Claude Code usage. A colleague beside her only cares about yesterday, and a third teammate wants everything on record.

Anthropic's session-report skill, in the anthropics/claude-plugins-official repository, handles all three requests. Its default window is the last 7 days, passed to the bundled analyzer as `--since 7d`. The skill tells Claude to honor a different range when the user passes one, such as `24h`, `30d` or `all`. For the lead's month, the command becomes:

```sh
node <skill-dir>/analyze-sessions.mjs --json --since 30d > /tmp/session-report.json
```

The colleague would ask for `24h`. For an all-time report, the `--since` flag is omitted:

```sh
node <skill-dir>/analyze-sessions.mjs --json > /tmp/session-report.json
```

In both commands, `<skill-dir>` is the directory that contains the skill's SKILL.md.